Finding error events for one application in Datadog RUM (real user monitoring) can start from this example query:

```
@type:error @application.id:<id> @error.source:source
```

The query goes in `filter.query` of a body shaped as `{"filter":{"query","from","to"},"sort","page"}`, sent to `POST /api/v2/rum/events/search`. Besides errors, that endpoint searches sessions, views, actions and resources. The example and the body shape appear in the Datadog API reference of the `datadog-api` skill, in the datadog plugin of Anthropic's claude-tag-plugins repository.